The developers on Elena's team already have Claude repair red checks and answer reviewers, but they complain that the work eats into their personal usage and is done as them. As engineering manager, Elena would rather the organization carry the cost under one shared identity.

Her developers are using auto-fix and the `/steward` command. Both work on failing checks and review comments, and both run in a person's own sessions, act as that person, and count against that person's own usage.

PR Steward fits Elena's goal better. It's an agent for a team's open GitHub pull requests, in public beta on Claude's Team and Enterprise plans. It acts as the Claude GitHub App and bills the organization. An Owner or someone with the Claude Ship Admin permission turns it on. One side effect matters to her team: an auto-fix request fails on a pull request that PR Steward is watching.